Two results sit on a screen at a studio that makes a screenwriting partner on Claude Sonnet 5.5. Patch A turned its line in the request comparison to MATCH. Patch B, meant to stop images being dropped by a size cap, left the comparison exactly as it was.

Both patches address preserved thinking, the Claude API rule that edits to the system prompt, tools or earlier messages invalidate later `thinking` blocks. The comparison is the pair diff from `prefix_diff.py`, which prints one attribution line per edit. Patch A is kept, provided any quality eval that applies holds steady.

Patch B has two possible explanations. It may be a miss: no test conversation held enough images to reach the cap, so the path never ran. The remedy is to extend the slice of conversations, not to claim success anyway. Otherwise the diagnosis was wrong, and the edit originates elsewhere.